Among the success criteria of the Model Context Protocol (MCP) Transports Working Group is one that concerns the official MCP SDKs. It applies to transport changes that affect those SDKs and asks two things of them: coordination with the SDK Working Group, and clear implementation guidance. The two groups coordinate on feasibility, reference implementations and rollout sequencing.